Choosing the HTTP client that carries streams in the Anthropic PHP SDK takes two steps. First, create a PSR-18 client that can stream, for instance Guzzle constructed with the array `['stream' => true]`. Second, hand it over when creating the SDK client for the Claude API:

```php
use Anthropic\RequestOptions;
use GuzzleHttp\Client as GuzzleClient;

$myStreamingClient = new GuzzleClient(['stream' => true]);
$client = new Client(
    requestOptions: RequestOptions::with(streamingTransporter: $myStreamingClient),
);
```

The request option that receives it is `streamingTransporter`.